**We have hundreds of sample prompts in our eval set. How many should a Claude API prompt caching probe replay?**

Just one. A cache probe takes a single representative request and sends it to the Claude API twice, with byte-identical content on both sends. Pick a request that looks like your normal traffic, and write the script for your project's own stack.

Representative matters here: the minimum cacheable prefix differs by model, so a cut-down prompt may not cache even when the real one does. Identical matters too, so watch for dynamic content such as a timestamp that changes between the sends. The probe prints the usage meters for both requests and exits non-zero when the second `cache_read_input_tokens` is zero. It spends real tokens and may execute the project's tools.